A Ruby app for a seed catalog crashes in its error handler while trying to mark a job as failed. The job ID is `nil`, and no job was ever announced.

Claude Managed Agents (beta, header `managed-agents-2026-04-01`) uses one event, `workflow_run.error`, for two cases: an error of a workflow run, and a start that the server refused. It arrives on the session's stream when the agent has dynamic workflows turned on, and it includes an `error` field (`Error` in C# and Go).

When no run was created, `workflow_run_id` is `null`. Ruby sees `nil`, Python `None`, Java `Optional.empty()` and Go `""`. The handler should test the ID first. With `nil`, it reports the contents of `error` as a start that produced no run; with an ID, it attaches the error to that run.